**I saw incident.io in the Claude plugin marketplace. What does that plugin cover?**

The incident.io plugin, listed in the Claude plugin marketplace on claude.com, is described as making your agent fluent in incident.io. Its scope has three parts. The first is incident work: responding to incidents and investigating them. The second is on-call work, meaning on-call schedules and escalations. The third is authoring operational content, which the listing names as runbooks, skills, plugins and architecture docs. That content is the material that incident.io investigations draw on, so the plugin handles both the incidents themselves and the writing of the documents used when investigating them.